**I just inherited a Google Tag Manager container from an agency. Is there a Claude skill that gives me an inventory of what's in it and flags the odd stuff?**

The `gtm-container-audit` skill in PaidSync's Google Tag Manager Skills plugin, available in the Claude marketplace, is described as doing this. It audits a Google Tag Manager container either from its export or from the live container. PaidSync's listing says the audit covers every tag by vendor and type and what each tag fires on. It also covers paused tags, tags with no trigger and duplicate base tags, among other items. For an inherited container, an export is enough to run it.